An operator who wants to adjust how an MCP tunnel deployment behaves in Claude Enterprise has two kinds of settings to look at: proxy settings and chart values. Together these make up the configuration of the tunnel stack, meaning the components run in the organization's own network, such as the tunnel client `tunnel-client` and the proxy `mcp-proxy` that reaches the MCP servers. Anthropic's reference topic for both kinds of settings is named Configuration.